**If I have an allow entry and a deny entry in Claude Code that both match the same tool call, does the allow win because I added it on purpose?**

No, the deny wins. Those entries are permission rules: settings that allow a tool invocation, ask about it, or deny it, matched on the tool's name and its argument pattern. Claude Code checks them in a fixed order, deny rules first, ask rules second, allow rules last, and it stops at the first match. A call matched by a deny rule never reaches your allow rule, and a call matched by an ask rule but no deny rule gets asked about even if an allow rule also fits. Permission rules are the fine-grained layer, applied on top of the session's broader permission mode.